**What the Claude Connectors directory lists**

The Connectors directory is a browsable listing of integrations, called connectors, that link Claude to other services. It contains two kinds of entry: verified integrations and community integrations. Because both kinds appear there, being listed in the directory doesn't by itself mean that an integration is a verified one. You can open the directory in claude.ai at https://claude.ai/customize/connectors.